A trailing space in a sandbox path matters in Claude Code from version 2.1.349. On macOS, Linux and WSL, a path ending in a space opens only the exact name as written, space included. Users with an accidental space at the end of an entry should delete it. The two sandbox settings affected are `allowRead` and `allowWrite`.